"Should we start with the app or the site?" asks Daniel, a project manager at a university admissions office that wants an enquiry bot in both places. His mobile contractor is ready to begin, but nothing has been published yet.

According to the "Virtual Agent Campaign Web and Mobile Wrapper" use case in the Zoom plugin, a partner-built Claude plugin in the GitHub repository anthropics/knowledge-work-plugins, the typical flow starts on the web. Step one is to configure campaign targeting and publish the bot flow. Step two is to validate web behavior with campaign controls and event listeners.

Mobile work follows those two steps, and it embeds the same campaign URL in Android/iOS WebView containers. Daniel therefore schedules the Zoom Virtual Agent targeting and publishing first, the web validation second, and the contractor's embedding after that.